velocyto is one of the tools that the scvi-tools skill's veloVI reference, in Anthropic's bio-research plugin, uses to generate spliced and unspliced counts for RNA velocity. It works from BAM files and is run on Cell Ranger output with the `run10x` subcommand, which takes the Cell Ranger output path and a GTF gene file. The result is a loom file, `velocyto.loom`, with spliced and unspliced layers.

```bash
velocyto run10x /path/to/cellranger_output /path/to/genes.gtf
```